**Finding off-brand colors, old logos and missing legal copy**

To catch outdated logos, off-brand colors and absent legal copy across a set of marketing exports, keep the PNG/JPEG assets in one folder with the brand-guidelines PDF and the legal sheet. That folder is the required context. Point a Claude Cowork project at it, and Claude Opus 5.5 reads the two reference documents first and then tests each asset in the folder against what they say.